**How a fold can affect neighbouring subagents**

The single-agent-loop-kit from Anthropic warns about a side effect of folding, the change that turns a subagent into a skill and tools in the main agent. A fold gives the main agent tools that subagents still in place may also start from. According to the kit, once the main agent has a lookup in hand, it can answer a neighbouring domain's question itself, working from less than the subagent would have gathered, and stop delegating. In the kit's own example run, this showed up as one rep (one repeated run of a task) failing out of several.